A researcher at a public library has uploaded a circulation spreadsheet from her Python Slack bot. She now has a file ID but no idea how the analyst agent will open the data or know where it is.

In Claude Managed Agents, an uploaded Files API file is attached to a session as a resource with a mount path, the location where the file appears inside the session. The Claude Cookbook's Slack data analyst bot (April 8, 2026) mounts the file and also writes the path into the user's question:

```python
resources = []
mount = "/mnt/session/uploads/data.csv"
resources.append({"type": "file", "file_id": uploaded.id, "mount_path": mount})
question += f"\n\nThe data is mounted at {mount}."
```

`uploaded` is the result of `client.beta.files.upload`. The list is passed as `resources=resources` to `client.beta.sessions.create`, and the appended sentence tells the agent where to find the data. If the mention has no attachment, the list stays empty.